Generating 3D models, textures and images, rigging and animating characters, and getting models ready for 3D printing are the tasks that one Claude marketplace plugin lists as its purpose. All of this work is done with the Meshy AI API, and the plugin itself is named Meshy. Its marketplace page, claude.com/marketplace/plugins/meshy, marks it as "Anthropic verified".